# Self-test: which Claude model and platform pairs support task budgets?

Task budgets are a beta Messages API feature that gives Claude an advisory token allowance for a full agentic loop. For each pairing, decide whether the model is listed for the feature on that platform, then read the answer.

**1. Claude Mythos 5.1 on Claude Platform on AWS.**
Not listed. Claude Mythos 5.2, 5.1 and 5 have task budgets on the Claude API, on Claude Models on Google Cloud (Anthropic managed and Google managed) and on Microsoft Foundry (hosted on Anthropic). AWS and Foundry (hosted on Azure) omit them.

**2. Claude Fable 5 on Claude Platform on AWS.**
Listed. Claude Fable 5.2, 5.1 and 5 appear on AWS, the Claude API, both Google Cloud offerings and Foundry (hosted on Anthropic).

**3. Claude Fable 5.1 on Microsoft Foundry (hosted on Azure).**
Not listed. Azure-hosted Foundry has no Fable model for task budgets.

**4. Claude Opus 4.7 on Claude Models on Google Cloud (Google managed).**
Listed. Claude Opus 4.7 and Claude Opus 5.6 are supported on every platform that offers the feature except Foundry (hosted on Azure).

**5. Claude Mythos Preview on Microsoft Foundry (hosted on Anthropic).**
Not listed. Only the Claude API includes Claude Mythos Preview, and its 15 models form the longest list.

**6. Claude Mythos 5 on Claude Models on Google Cloud (Anthropic managed).**
Listed. Mythos 5 is a separate entry from Mythos Preview, and both Google Cloud offerings carry it.